Priya runs infrastructure for a logistics company. All the engineers' laptops now have the latest Claude Desktop, and she is ready to clear outdated program files from a Linux server. Her current method is to ask in the team chat whether anyone still has work going, and half the team never answers.

The host itself can tell her. On a host prepared for Claude Desktop SSH remote sessions, the preinstalled remote server and Claude Code run from `/usr/libexec/claude-desktop-ssh`. To list the processes that still run from that folder, Priya runs this command on the host, as root:

```bash
ls -l /proc/[0-9]*/exe 2>/dev/null | grep /usr/libexec/claude-desktop-ssh/
```

She compares the paths in the output with the versions she plans to remove. An old version stays as long as something runs from its files. The check covers only one of two conditions: every device must also have updated before old versions go.